The `validate-plugins` action from anthropics/claude-plugins-community is referenced in a workflow by commit SHA, never by `@main`. Its README's PR example grants the job `contents: read`, checks out with `actions/checkout@v4` and `fetch-depth: 0`, and then calls the action with `marketplace-path`, whose default is the same value shown here.

```yaml
jobs:
  validate:
    runs-on: ubuntu-latest
    permissions:
      contents: read
    steps:
      - uses: actions/checkout@v4
        with:
          fetch-depth: 0
      - uses: anthropics/claude-plugins-community/.github/actions/validate-plugins@<PINNED-SHA>
        with:
          marketplace-path: .claude-plugin/marketplace.json
```